`read_pdf_content` is one of the tools in PDF Tools, a plugin in the Claude marketplace. If a selected `read_pdf_content` extraction has no text, the plugin returns a rendered image of page 1 when one is available. The listing adds a warning about coverage: mixed text/raster documents, and raster (image) pages after page 1, are to be treated as potentially unrecognized by broad text reads.